This `messages` array, sent to Claude Opus 5.6 through the Claude Messages API, is rejected with a 400 error:

```json
[
  {"role": "user", "content": "Draft the release notes."},
  {"role": "system", "content": "Use sentence case for headings."},
  {"role": "user", "content": "Include the bug fixes."}
]
```

The second entry sits correctly behind a `user` turn, but another `user` turn follows it. Only an `assistant` turn or the end of the array is allowed there. What precedes it may be a `user` turn or an `assistant` turn ending in a server tool result. These limits define where a content-carrying mid-conversation system message can go.